**What the Skills API returns when listing**

The Skills API, part of the Claude API, responds to a list request with the metadata of each Agent Skill. Metadata here means two things: the Skill's name and its description. Claude loads this same metadata at startup and uses it to determine which Skills are available. A Skill's full instructions are not loaded at that point.